Did the Claude API answer, or did no response arrive? The Python SDK's exceptions split along that line. With no response yet, a connection failure of any kind, including the SDK ending its wait, is caught by `anthropic.APIConnectionError`, and that client timeout alone by `anthropic.APITimeoutError`. When the API did answer with an error response, or sent an error event in a stream, the class to catch is `anthropic.APIStatusError`. Statuses without a dedicated class, 402 for example, are recognized by comparing that exception's `status_code`.